A bioinformatics postdoc starts the tests in the Text-to-SQL cookbook from Anthropic's claude-cookbooks repository, and her terminal shows this message:

```
python: command not found
```

The cookbook's evaluation README explains the cause. Its tests run with promptfoo, and by default promptfoo runs `python` in the user's shell. When no python binary is present, this error appears. The README therefore tells users to make sure that `python` points to the appropriate executable, which in her case means checking what her shell finds under that name. The README also offers an override: the `PROMPTFOO_PYTHON` environment variable lets her choose which Python binary promptfoo uses in place of the default.